**Can an archived tunnel's hostname be assigned again?**

It cannot. Once Anthropic has assigned a hostname to an MCP (Model Context Protocol) tunnel in the Claude API, no other tunnel anywhere shares it, and no later tunnel receives it, even when the original has been archived. The hostname with these guarantees is the `domain` field of the `BetaTunnel` object in the Tunnels API, a research preview that needs `anthropic-beta: mcp-tunnels-2026-06-22` and can change with no deprecation period.